**Our backend is Go, with a legacy PHP app on the side. The caching snippets I find all use snake_case. How do I read cache hits from Claude in my languages?**

The Claude API field `cache_read_input_tokens`, the count of tokens served from the prompt cache on a request, is exposed under a differently cased name in several SDKs:

| SDK | Accessor |
|---|---|
| Go | `resp.Usage.CacheReadInputTokens` |
| C# | `resp.Usage.CacheReadInputTokens` |
| Java | `.usage().cacheReadInputTokens()` |
| PHP | `$message->usage->cacheReadInputTokens` |

Go and C# share the Pascal-case form, PHP uses a camel-case property, and Java uses method calls. The snake_case snippets you found fit the Python, TypeScript, Ruby and Rust SDKs, where the accessor is `response.usage.cache_read_input_tokens`.